Rafael manages developer tooling at a media company with two Anthropic organizations. One is managed in the Enterprise Admin Console. The other is an older Claude Console organization whose server-managed settings distribute plugins and environment variables. He is scheduling updates across the fleet and wants the older organization's setup to keep working.

The company's computers name the first organization in the `allowedAdminConsoleOrgUUIDs` managed setting. Claude Code 2.1.337 and later, and standard Claude Desktop 19.9903.0 and later for the sessions that the app starts, limit the server-managed settings of any organization missing from that list. Rafael should therefore add the second organization's ID before developers update to either version:

```json
{
  "allowedAdminConsoleOrgUUIDs": [
    "xxxxxxxx-xxxx-xxxx-xxxx-xxxxxxxxxxxx",
    "yyyyyyyy-yyyy-yyyy-yyyy-yyyyyyyyyyyy"
  ]
}
```

The same advice applies to a claude.ai organization that has server-managed settings.